Priya is building an internal assistant on Claude for her engineering team. She wants it to answer questions about the team's GitHub repositories using tools that another program provides, and she has started sketching her own code to format and pass messages to that program.

The component for this job is an MCP client. In MCP, an MCP server is the component that provides tools, and the MCP client is the communication bridge between an application's own server and MCP servers. It acts as the access point to every tool an MCP server offers. Priya places the MCP client inside her server and connects it to an MCP server for GitHub. Whenever the assistant needs external functionality, her server asks the client, and the client handles the message passing and protocol details for her.